**Q: I understood that PR Steward has limits on approving and merging pull requests. Those still protect us if we run it on our own infrastructure, right?**

Don't count on it. PR Steward's limits on approvals and merges are described for Anthropic-hosted sessions only. In a self-hosted environment, Claude can reach GitHub directly using any GitHub credential that a session is able to read. When an approval is made that way, Anthropic's service can't refuse it, and GitHub can count it toward the approvals that you require on a pull request. Before you select a self-hosted environment for PR Steward, check which GitHub credentials a session on your runners can read.